If an intruder may have reached the host or cluster that ran a Claude Enterprise MCP tunnel, restoring service begins with that infrastructure: it is rebuilt or replaced first. Tokens and the certificate authority (CA) must be new as well, and connectors are added once more. An Owner and the stack's engineer carry this out by setting up a new tunnel, following the Helm setup or the Docker Compose setup.